**Branching on outcome while reading evaluation results**

*My evaluation run went through Claude's Message Batches API and has ended. In Python, what's a clean way to treat passes, errors and timeouts differently?*

Iterate over `client.messages.batches.results(...)`, pull out `result.result`, and match on its `type`:

```python
import anthropic

client = anthropic.Anthropic()
batch_id = "msgbatch_01HkcTjaV5uDC8jWR4ZsDV8d"

for result in client.messages.batches.results(batch_id):
    outcome = result.result
    match outcome.type:
        case "succeeded":
            print(f"Success! {result.custom_id}")
        case "errored":
            print(f"Error {result.custom_id}")
        case "expired":
            print(f"Request expired {result.custom_id}")
```

The Python SDK streams the results file in memory-efficient chunks, and your loop handles one result at a time. `result.custom_id` tells you which request, here which test case, the outcome belongs to. A fourth result type, `canceled`, can get its own case if you ever cancel batches.